Agree on targets, find the biggest bottleneck, and fix it with one team: these are the three steps Anthropic gives for starting toward an AI-native software development life cycle (SDLC). The fix in the last step is scoped to a single team. The steps, along with the prerequisites for beginning, come from Anthropic's piece "The path to an AI-native SDLC: where and how to start."